**Tired of rewriting the same while-loop in every agent**

*Each Claude project of mine repeats it: send a request, look for tool calls, run them, send results, go again. Surely something does this already?*

The SDK tool runner does, currently in beta. You supply the tool functions. The runner calls the API, detects Claude's tool use requests, executes your functions, delivers the results to Claude, and repeats until Claude stops calling tools. It ships in the Python, TypeScript, Java, Go, Ruby, PHP and C# SDKs.

It is recommended over a manual loop and is the default for custom-tool agents on the Messages API. Keep your hand-written loop only for agents that need human approval, custom logging, conditional execution, or async tools (slow calls answered immediately with `status: "running"`), which the runner doesn't support.